**My understanding is that the AWS Agents plugin only deals with single, standalone agents. Right?**

No, that is mistaken. The AWS Agents plugin in the Claude plugin marketplace lists multi-agent and A2A orchestration among its skills, so coordinating several agents is within its scope. It also includes skills for connecting tools to agents, and its listing names two routes for this: Gateway and MCP. Both skill areas belong to the plugin's wider purpose of building, deploying and operating AI agents on AWS, alongside scaffolding agents with Amazon Bedrock AgentCore using Strands or LangGraph.